Omar volunteers as treasurer for a neighborhood association and inherited a Slack channel about grant applications. He suspected nobody had used it in a long while and wanted to find out whether it was still alive before posting there.

The `summarize-channel` command in the partner-built Slack plugin, part of Anthropic's GitHub repository anthropics/knowledge-work-plugins, includes an instruction for quiet channels. Its final step reads: "If the channel has very little recent activity, say so and note the last time a message was posted." After Claude finds the channel with `slack_search_channels` and reads its recent messages with `slack_read_channel`, it is told to state plainly when there is very little recent activity. It also reports when the last message went up. If the grants channel has gone quiet, Omar would get that statement along with the time of its most recent post.